A consultant sets up Claude Desktop on third-party (3P) for clients with different infrastructure, and each one asks how staff can get results from the internet. Claude Desktop on 3P offers four web search options, and the client's existing setup points to the right one:

* **Provider-native search** fits Google Cloud's Agent Platform, Microsoft Foundry, the Anthropic API, Claude Platform on AWS and Claude Models on Google Cloud (Anthropic managed). Claude Desktop needs no setting.
* **Built-in search**, set in `managedMcpServers`, fits Amazon Bedrock, a custom gateway, or any provider when the administrator wants to choose the backend: Brave, Tavily, Exa or their own server.
* **Gateway-side search** fits a custom gateway that is already running, and it is set in that gateway's configuration.
* **A remote search MCP**, also set in `managedMcpServers`, fits a search MCP server that is already running, or Amazon Bedrock AgentCore.